Ethan's formatting script, shipped in a Claude Code plugin, runs for everyone except a designer whose folder path contains a space. On that machine the path gets split in two.

The cause is quoting in the plugin's hook, the entry in `hooks/hooks.json` that runs the script automatically. When a hook's `command` has no `args`, it runs through a shell. The `${CLAUDE_PLUGIN_ROOT}` path should then be wrapped in double quotes so that the expanded path stays one shell word. Inside JSON, those quotes are escaped:

```json
{
  "type": "command",
  "command": "\"${CLAUDE_PLUGIN_ROOT}/scripts/format.sh\""
}
```

The alternative is to pass `args`. In that form no shell is involved and each element is passed as one argument, so it needs no quoting. Ethan's hook has no `args`, which means adding the escaped double quotes is the fix.